Priya manages a pottery supply store and wants to know what will happen, and in what order, after she forwards an angry refund demand to Claude.

The refund-denial example in the ticket-deflector skill of Anthropic's Small Business plugin (`deny-refund-request.md`) lays out the sequence once the owner forwards the email:

1. Look up the customer's transaction in PayPal.
2. Look up the customer's contact record in HubSpot.
3. Check the written policy.
4. Draft a reply and present it to the owner for review.
5. Get the owner's approval.
6. Skip the refund approval prompt, because no refund is being issued.
7. Send the reply via Gmail and log a note in HubSpot.
8. Report back to the owner.

For Priya, this means she reads and approves the draft before the reply goes out. The policy check comes before drafting, since its result decides what the reply says.